Four provisions belong in a Data Processing Agreement when consumers' "nonpublic personal information" (NPI) or financial account data is processed under GLBA / Reg P. A clean carve-out keeps the CCPA § 1798.145(e) exemption from accidentally waiving GLBA-level obligations. Incident notice must reach FTC/OCC timing where that applies. Safeguards wording should align with the Safeguards Rule, 16 C.F.R. Part 314. NPI sharing is restricted consistently with Reg P and 15 U.S.C. § 6802(a)-(c), barring marketing disclosures to non-affiliated third parties absent opt-out / opt-in. This checklist comes from dpa-review, a privacy-legal plugin skill in Anthropic's claude-for-legal GitHub repository.